**Migration of memory in a HIPAA-ready organization**

The migration of memory, which Anthropic turns on separately for each organization, still runs for a HIPAA-ready organization that moves Claude Desktop from a cloud provider to Claude Enterprise. Claude copies the user's memory and project memory into Claude Enterprise on the same computer, and tasks there can send the copied notes to Anthropic. What differs is the later step: in a HIPAA-ready organization, a project's memory doesn't go to the user's Claude account.